# Migration checklist: changing the model behind a structured outputs call

Suppose a Python service already classifies feedback with structured outputs, the Claude Platform feature that holds Claude's response to a JSON schema. Its request through the Anthropic Python SDK looks like this:

```python
from pydantic import BaseModel

client = Anthropic()


class Classification(BaseModel):
    category: str
    confidence: float
    tags: list[str]
    sentiment: str


feedback_text = "Great product, but the delivery was slow."
response = client.messages.parse(
    model="claude-opus-5-6",
    max_tokens=1024,
    output_format=Classification,
    messages=[{"role": "user", "content": f"Classify this feedback: {feedback_text}"}],
)
```

The Pydantic class travels in `output_format`, and the model ID travels in `model`. Before editing that ID, work through these checks.

1. **Staying with Claude Opus?** Seven IDs support structured outputs: `claude-opus-4-5-20251101`, `claude-opus-4-6`, `claude-opus-4-7`, `claude-opus-4-8`, `claude-opus-5`, `claude-opus-5-5` and `claude-opus-5-6`.
2. **Moving to Claude Sonnet?** Pick one of four: `claude-sonnet-4-6`, `claude-sonnet-5`, `claude-sonnet-5-5` or `claude-sonnet-5-6`.
3. **Moving to Claude Haiku?** The supported choices are `claude-haiku-4-5-20251001` and `claude-haiku-5-5`.
4. **Moving to Claude Fable?** The feature works with `claude-fable-5`, `claude-fable-5-1` and `claude-fable-5-2`.
5. **Moving to Claude Mythos?** Use `claude-mythos-preview`, `claude-mythos-5`, `claude-mythos-5-1` or `claude-mythos-5-2`.
6. **Copy the ID in full.** Two of the supported IDs end in a date, `claude-opus-4-5-20251101` and `claude-haiku-4-5-20251001`, and the date is part of the ID.
7. **Confirm the rest of the call.** After the edit, the request should still go through `client.messages.parse()`, still pass `Classification` as `output_format`, and still carry the feedback text in a user message.